**Q: Has Claude Code always guarded reads and searches against a symlink being swapped after the permission check? Some of our machines run older builds.**

No. Before v2.1.251, Claude Code re-confirmed a path's resolution for file writes only. On those versions, a link replaced after the permission check could send a read or a search to a different location, and no message would appear. Of the current path refusals, the earlier builds show just three, all for writes: the parent-directory one (`its parent-directory symlink resolution changed after permission was checked`), `Refusing to write through symlink`, and `Refusing to write into symlinked directory`. Machines need v2.1.251 or later for the re-check to cover reads and searches as well.